**Seeing which messages Claude hasn't reached in Claude Code**

To check which of your messages Claude has yet to begin on in Claude Code, look at their color. Gray text marks a sent or queued message that Claude hasn't started responding to. When a message goes into the queue with code selected in a connected IDE and attached to it, the selection that travels with it is the one in place when you hit `Enter`. Both behaviors are part of how Claude Code handles messages queued while Claude works.